A tunnel that still works an hour after its allowed addresses were edited has not necessarily been tested against the new list. In Claude Enterprise, a connected MCP tunnel client becomes subject to the edit only when it connects again, and it does so within 24 hours. Allow for that full period after any change to the Claude IP allowlist before concluding that the client's address is accepted.